To call the Claude API from a .NET project, a developer needs the right NuGet package, and the listing to look for is https://www.nuget.org/packages/Anthropic. Running `dotnet add package Anthropic` installs it. Anyone looking for the same library on GitHub will find it under the `anthropics` account, at https://github.com/anthropics/anthropic-sdk-csharp. Both addresses belong to the Anthropic C# SDK, whose package name is simply `Anthropic` while its repository is called `anthropic-sdk-csharp`.